# How to run a mixed batch of Claude tool calls and stop after a failure

Consider a coding agent on the Claude API, written with the Python SDK for `claude-opus-5-6`. Its custom tools include `write_file` and a tool that runs tests. One response may hold `tool_use` blocks (individual tool calls) for both.

For custom tools, the API leaves scheduling to the developer: concurrent execution with `asyncio.gather` or `Promise.all`, one call after another in the order given, or a blend. Only the computer use and browser use tools are stricter; their batched calls must go sequentially. Independent reads are usually safe to overlap and finish sooner that way. Here the write has a side effect that the tests depend on, so sequential execution is the better fit.

In this loop, `response` is Claude's tool-calling response, `messages` and `tools` come from that request, and `run_tool` is the application's own dispatcher.

```python
tool_uses = [block for block in response.content if block.type == "tool_use"]
tool_results, failed = [], None
for tool_use in tool_uses:
    entry = {"type": "tool_result", "tool_use_id": tool_use.id}
    if failed:
        entry["is_error"] = True
        entry["content"] = f"Not executed: the preceding {failed} call failed."
    else:
        try:
            entry["content"] = run_tool(tool_use.name, tool_use.input)
        except Exception as exc:
            failed = tool_use.name
            entry["is_error"] = True
            entry["content"] = str(exc)
    tool_results.append(entry)

messages.extend([
    {"role": "assistant", "content": response.content},
    {"role": "user", "content": tool_results},
])
final_response = client.messages.create(
    model="claude-opus-5-6", max_tokens=1024, messages=messages, tools=tools
)
```

Calls that never ran are not dropped. Each still receives a `tool_result` marked `is_error: true` with a short reason, such as "Not executed: the preceding write_file call failed." The assistant turn and one user message of results are then appended, and the follow-up request reuses the same `tools`.